While reviewing a smart-greenhouse alert service, an engineer raises a worry: if the service presents an identity token with only minutes left, does it walk away with a full hour of Claude API access?

It does not. Workload Identity Federation (WIF), which converts an identity provider's JWT into a short-lived Anthropic token, caps the new token at twice the JWT's remaining lifetime. That bound keeps the Anthropic token from outliving the upstream identity by more than a small margin. The federation rule's `token_lifetime_seconds` is the other bound, the lower of the two applies, and the result is never under 60 seconds.

With the rule at its 3,600-second default:

* A JWT with 40 minutes left yields 3,600 seconds, limited by the rule.
* A JWT with 5 minutes left yields 600 seconds.
* A JWT with 10 seconds left yields 60 seconds, the floor.